**What does a sample URL check for the browser toolset look like?**

*I'd like a starting point for a `url_policy` helper in the beta browser toolset of Anthropic's Python SDK.*

This example isn't production grade:

```python
import re
from urllib.parse import urlsplit

ALLOWED_HOSTS = ("example.com", "iana.org")
SCHEME_PREFIX = re.compile(r"[a-z][a-z0-9+.-]*:", re.IGNORECASE)


def is_allowed(url: str) -> bool:
    if url.lower() == "about:blank":
        return True
    with_scheme = url if SCHEME_PREFIX.match(url) else f"https://{url}"
    try:
        parts = urlsplit(with_scheme.replace("\\", "/"))
    except ValueError:
        return False
    host = parts.hostname or ""
    listed = any(host == name or host.endswith(f".{name}") for name in ALLOWED_HOSTS)
    return parts.scheme in ("http", "https") and listed
```

It allows `about:blank`, adds `https://` when no scheme leads the URL, and turns `\` into `/` because browsers read web URLs that way. Only `http` and `https` URLs on a listed host or its subdomain pass. The TypeScript version, `isAllowed`, parses with `URL.parse`.